**Risk register: what can be lost or exposed**

Four risks for operators of self-hosted Claude Managed Agents, with cause and control for each.

**Session files.** Enabling the egress gateway (the proxy between sandboxes and the internet) on Kubernetes leaves older sandboxes unable to start their workers, so they are all removed. You scale `cma-dispatcher` to zero replicas, delete all `sandboxwarmpools` and `sandboxclaims` in `cma`, add `sandboxes` on GKE, and repeat `kubectl -n cma get sandboxes,pods,pvc` until it finds nothing. *Reversible:* no. The `/workspace` files of every session, finished or not, are gone. *Control:* copy what you need first. An environment with no past sessions skips the step.

**The CA private key.** The gateway needs a certificate authority: a P-384 EC certificate, good for 825 days, kept as TLS secret `cma-egress-ca` in `cma` and as a configmap of the same name (`ca.crt`) in `cma-server`. A random gateway key also goes into both namespaces as secret `cma-egress-gateway-key`, key `gateway-key`. Whoever obtains `egress-ca.key` can impersonate any website to the sandboxes. *Control:* delete the file once the cluster objects exist.

**Stored secrets going missing.** The `secret_store` section sends vault credential secrets to a secret manager. Removing it, aiming `address` at another Vault, or altering `type`, `prefix`, `region`, `project`, `vault_url`, `mount` or `namespace` hides earlier secrets from the server. The last two are optional and specific to HashiCorp Vault. *Reversible:* only by restoring the old values.

**Credentials shared across groups.** The server's one identity can read the entire prefix. *Control:* groups that must stay apart get separate deployments, each with a separate identity and a separate prefix or key vault.